**Hands-free mode in Claude voice mode: where it works best**

Hands-free mode is the default way of talking in Claude voice mode (beta). Claude listens continuously and responds at natural pauses in the user's speech. This mode performs best in a quiet space where Claude can detect only one voice. In a noisy or crowded environment, the recommended step is to switch to push-to-talk mode, in which the user holds a button while speaking and releases it when done.